A media company's data engineer runs some Claude jobs in batches and others in a faster mode. She wants to see what each choice costs and has been tagging invoices by memory.

Two dimensions of the Claude API's beta Get Cost By Dimension endpoint cover this. `group.service_tier` is the tier the usage was served at: `batch`, `flex`, `flex_discount`, `priority`, `priority_on_demand`, or `standard`. `group.speed` is the inference speed mode, `fast` or `standard`. Each is null unless it is in `group_by[]`.

```bash
curl -G https://api.anthropic.com/v1/organizations/analytics/cost \
    -H 'anthropic-version: 2026-10-21' \
    -H 'anthropic-beta: analytics-usage-cost-2026-08-24' \
    -H "Authorization: Bearer $ANTHROPIC_API_KEY" \
    -d 'starting_at=2026-09-01T00:00:00Z' \
    -d 'group_by[]=service_tier' \
    -d 'group_by[]=speed'
```

The response has one row per combination with cost in the range. `service_tier` is also null for usage that has no service tier, such as code execution.